**Pathmode MCP Server**

The Pathmode MCP Server is the server described in the Pathmode plugin listing in the Claude marketplace. It connects Claude Code, Cursor and other AI agents to a product team's Intent Layer, Pathmode's name for what agents are linked to when they get specifications and strategy context. The aim stated in the Pathmode listing is that agents "build the right thing, not just any thing."